**In my access matrix for Claude Models on Google Cloud (Anthropic managed), I filed "update a work item" under `environments.update`, since work items sit under the environment's URL. A reviewer flagged it. Who's right?**

The reviewer is. `environments.update` authorizes a single route, the one that changes the environment itself. Updating a work item belongs to `environments.processWork`, a separate Google Cloud IAM permission that covers the actions of a self-hosted sandbox worker.

```
POST /v1/environments/{environment_id}                  environments.update
POST /v1/environments/{environment_id}/work/{work_id}   environments.processWork
```

Polling for work, acknowledging work items, sending heartbeats and stopping work items go under `environments.processWork` too. The role columns of your matrix come out the same for both rows: `roles/claude.user` and `roles/claude.admin` hold both permissions, and `roles/claude.viewer` holds neither.